The maker of a bike-share app has a support agent and would like to run its server in the company's own Kubernetes cluster. The developer looks for a sign-up button and finds none.

Self-hosted Claude Managed Agents fits this goal: its server deploys with Docker Compose or on Kubernetes. It is available on request, and the request goes to the company's Anthropic account team.

A second route applies when access was granted earlier. If the developer is a member of a Claude Console organization that already has access to self-hosted Claude Managed Agents, the steps are to sign in to the Claude Console at https://platform.claude.com and switch to that organization. Someone who belongs to several organizations should check which one is selected before contacting the account team.